**Q: Can I install the Claude Enterprise MCP tunnel Helm chart with no servers configured and add them later? If not, what's the format?**

A: The tunnel stack needs at least one route, so include one from the start. A route pairs a name with the internal URL of a server, and the pairs go under `gateway.config.routes` in `values.yaml`:

```yaml
gateway:
  config:
    routes:
      docs: http://docs-mcp.example.corp:8080
      search: http://10.0.12.7:9000
```

Build each name from lowercase letters, digits, and hyphens. Write each URL as `scheme://host:port` and stop at the port, because a path isn't allowed. The host can be a hostname or an IP address, as the two entries show. An `https://` URL additionally needs `include_system_cas` or a mounted `ca_file` in the proxy settings.